**`n·reps` as the noise dial**

The product `n·reps`, test cases times repetitions per prompt, controls how noisy a binary pass-rate eval of a Claude-powered app is. The 95% confidence interval has a half-width of roughly:

```
1/sqrt(n·reps)
```

With 25 test cases at 2 reps, that is about ±14 points. Doubling to 50 cases at the same 2 reps brings it to about ±10. Raising either factor tightens the interval, so test size and reps act as two knobs on one dial.